How long does it take before a patient's disease gets worse, and does the new therapy delay it? A hematologist designing a trial around that question needs a method suited to an outcome measured as time until something happens.

Anthropic's clinical-trial-protocol skill (anthropics/life-sciences) classes this as a time-to-event endpoint. When it is the primary endpoint, Section 9.4.2 of the generated protocol specifies Cox regression:

```
h(t) = h0(t) × exp(Treatment + [Covariates])
```

The outputs to report are the hazard ratio (HR) with a 95% confidence interval, the p-value, Kaplan-Meier curves, a log-rank test and the median time-to-event. Because the model assumes proportional hazards, the skill adds a check of that assumption using Schoenfeld residuals. The hematologist's results would be presented as a table of statistics, effect, confidence interval and p-value, with the Kaplan-Meier curves as the figure.